`The search failed, so this is not a "no matches" result: matches may exist` is a Claude Code tool error stating that the search itself failed. It differs from a search that completed and found nothing. Matching content may still be present, so the message must not be taken as proof that nothing matches.